When Claude is asked to choose the best search results for a user, it needs the question being asked and every candidate document, with an id attached to each one. The instruction that goes with this material is to pick the k documents most relevant to answering the question (k being how many are wanted) and to list them from most relevant to least. Claude Academy's Vertex AI course describes this structure as simple but effective and calls it the re-ranking prompt.